**Claude Security: personal access tokens**

A personal access token for Claude Security is created by a user in Claude Security settings. The token is limited to that user's own access: it can only see and change what the user can. Anthropic described these tokens on October 21, 2026, alongside the new Claude Security API for working with projects and findings.